**Q: In Claude's Messages API browser toolset, my understanding is that `scroll_to` works on an element and not on x/y coordinates. Have I got that right?**

You have. The `scroll_to` action scrolls an element into view, and its `target` is a `BrowserRefTarget`, meaning an element reference returned by an earlier `read_page` or `find` call. The only other field in `BrowserScrollToInput` is an optional `tab_id`, which defaults to the active tab when omitted.

```json
{"target": {"type": "ref", "ref": "ref_7"}}
```

The reference is scoped to the tab that produced it and goes stale after navigation or a major re-render. For scrolling at a position in the viewport, the toolset has a separate `scroll` action, whose `target` must be a coordinate target.